**Questions about adding authorization to an MCP server**

These answers describe the Model Context Protocol (MCP), version 2026-07-28.

**Does every MCP server have to implement authorization?**
No. It is optional, though strongly recommended in five situations: the server works with user-specific data (emails, documents, databases), someone needs to audit who performed which actions, the server grants access to its APIs that require user consent, the target is an enterprise environment with strict access controls, or usage must be rate-limited or tracked per user.

**My server uses stdio. Should it run the OAuth flow?**
The OAuth flow belongs to HTTP-based transports. Servers on the stdio transport should retrieve credentials from the environment, and since they run locally, credentials from libraries embedded in the server are also an option.

**In what order do things happen over HTTP?**

1. The MCP client sends a request without a token and gets a 401 with `WWW-Authenticate`.
2. It fetches the Protected Resource Metadata, the document that names the authorization servers the MCP server trusts.
3. It fetches the authorization server's metadata.
4. It identifies itself with a pre-registered ID or a metadata document.
5. It records the issuer and opens the authorization URL in a browser.
6. The user logs in and consents.
7. The client validates `iss`, the issuer value in the redirect, and exchanges the code for an access token.
8. It sends the MCP request again, this time with the token.

**Who issues the token in that sequence?**
The authorization server does, after authenticating the user. The MCP server, acting as an OAuth resource server, only validates tokens. The two can still be hosted together, or the authorization server can be a separate service.